**Briefing: the Code with Claude session "Picking the right model"**

"Picking the right model" is a Code with Claude session listed on claude.com at claude.com/code-with-claude/session/sf-picking-the-right-model. The listing describes the session in one sentence: "Hands-on techniques for testing and comparing models against your use case, so you can make a confident call each time a new release ships."

That description has four parts.

- **Approach.** The techniques are described as hands-on.
- **Activities.** Two are named, testing models and comparing models.
- **Yardstick.** Models are measured against the reader's own use case, meaning the particular job that the person needs a model to do.
- **Purpose.** The stated aim is a confident call, which here means a decision about which model to pick.

The listing also ties the decision to a recurring event. Its wording is "each time a new release ships," so the techniques are presented as something to apply again whenever a new model release arrives. The session's title and its description point at the same question, which is how to choose among models for a given use case.